**Briefing: The Numbers Behind IFS Nexus Black's Results With Claude**

**The company.** IFS Nexus Black makes AI-powered software for manufacturing, field service, energy, aerospace and defense companies. Its Claude-based AI assistant for engineers is called Resolve. The figures below come from Anthropic's customer story on IFS Nexus Black, and each measures something different.

**Four decades.** This is the length of experience of IFS, the global software company whose industrial knowledge IFS Nexus Black combines with AI specialists. IFS has worked across manufacturing, energy, utilities, telecoms, construction and engineering, aerospace and defense.

**25% faster.** Using Claude, IFS Nexus Black resolves faults in assets at a plant, at a site or in the field 25% faster, according to the story. It also helps manufacturers move from reactive repairs, made in response to a problem, to predictive maintenance, which catches a failure before it happens.

**38% of repairs.** This was the reactive share of repairs at a William Grant & Sons facility on Scotland's west coast before Resolve. The company, whose distilleries make Grant's whisky and Hendrick's gin, adopted Resolve after finishing a major expansion there. Fragmented data had forced technicians to respond to problems when they might have prevented them, and the downtime was costly.

**£8.4 million a year.** After Resolve cut downtime and raised output at the distillery, the team estimated annual savings of this size. Two limits apply: the figure covers that one site alone, and it was expected only once the team was in business-as-usual mode.